In-house users of Anthropic's Commercial Counsel plugin normally see nothing about matters, because matter workspaces are off by default for them and reviews draw on practice-level context. A team that turns them on under `## Matter workspaces` in the practice-level CLAUDE.md, but has no active matter, should be asked which matter applies, and can respond with `/commercial-legal:matter-workspace switch <slug>` or `practice-level`. This check opens the instructions of the vendor-agreement-review skill.